**Why a repository's extra hosts or write paths have no effect**

Hosts, write paths, proxy ports and list entries that a repository adds may do nothing for Claude Code's sandboxed Bash commands. This happens on v2.1.285 or later when managed settings enable `sandbox.enabled` and either turn `sandbox.network.allowManagedDomainsOnly` on or turn `sandbox.allowUnsandboxedCommands` off. From the repository's `.claude/settings.json` and `.claude/settings.local.json`, Claude Code then disregards hosts in `WebFetch` allow rules; write paths in `additionalDirectories`, `Edit` allow rules and `allowWrite`; the ports in `socksProxyPort` and `httpProxyPort`; and the items listed under `allowedDomains`, `allowMachLookup`, `allowUnixSockets`, `excludedCommands` and `ignoreViolations`.